**Long deliberation early, brief deliberation near the end**

Logs from an agent on Claude Opus 5.5 may show generous reasoning while most of its token allowance is unspent and less of it once the allowance runs low. That pattern is expected when the model chooses its own amount of thinking, because each thinking token is deducted from the same loop-wide total as tool calls and text. The two features involved are adaptive thinking and task budgets, the latter enabled on the Claude Messages API with `task_budget` and the beta header `task-budgets-2026-03-13`.